With a deadline an hour away, a grant writer wants Claude to put text onto a funder's cover sheet straight away. The PDF has no fillable fields, and Claude has already written fields.json, the file listing each field's label box, entry box and text. One step still comes before filling.

FORMS.md in the pdf skill of Anthropic's anthropics/skills repository says: "Always validate bounding boxes before filling". A bounding box is the rectangle that marks where a label or an entry sits. Claude runs:

`python scripts/check_bounding_boxes.py fields.json`

The check looks for boxes that intersect and entry boxes too small for the font size. Claude is told to fix any reported errors in fields.json before proceeding to the fill step.